Before a new hire's details go to payroll, the business owner should see and approve every value individually. Three steps achieve this: Claude displays the exact values, gets the owner's confirmation on each, and then hands off. Treating the payroll entry as a routine onboarding checklist item, for instance by sending the hire straight to Gusto, skips that review. This procedure comes from the hiring-screener skill in Anthropic's small-business plugin, whose gotchas file names the shortcut "auto-creating the payroll record" and counts it as a failure.